Over-obeyed instructions are stale prompt lines that a newer Claude model follows too literally, and their cost shows up as money. Anthropic measured two of them in a support-desk evaluation on Claude Opus 5. Taking out "verify twice" reduced the cost per ticket. Taking out "be maximally thorough" reduced it by nearly the same amount.